**Q: I'd like to force a browser `screenshot` first via `tool_choice`, then let sandbox code drive the browser. Possible?**

Neither is supported on client toolsets (`browser_toolset_20260801` and `computer_toolset_20260801`). The Claude API rejects each of these with an `invalid_request_error`:

- A `tool_choice` of type `tool` that names the toolset or one of its members. Use `auto`, `any` or `none`.
- A code execution caller in `allowed_callers`. Programmatic tool calling, where code in the sandbox calls tools, isn't available for toolsets, and the field accepts only `["direct"]`.
- `strict: true` on the entry.
- `input_examples` on the entry.

Anthropic defines the members' names, descriptions and input schemas, and your application runs each call. The optional fields the entry does accept are `configs`, `cache_control` and `allowed_callers`.